Events that behave randomly in a Zoom Meeting SDK app on Windows point to how the app manages its event listeners. Either a listener was attached more than once, or it was detached too early. The partner-built Zoom plugin for Claude records this as the third and last branch of the "Fast Decision Tree" in its "Meeting SDK Windows 5-Minute Preflight Runbook", a checklist intended for use before deep debugging.